Contract text is untrusted input, so the primary reading pass in Anthropic's Contract Reasoning skill holds no tools at all. Every document gets its own `claude -p` extraction, which can emit findings and nothing else. Those findings receive no special treatment, since the engine verifies them the same way it verifies rows from the skill's reader agents. Within the experimental Claude for Healthcare plugin, the script that runs this pass is `sweep.mjs`.